**`ANTHROPIC_DEFAULT_SONNET_MODEL` and `ANTHROPIC_DEFAULT_OPUS_MODEL` in Claude Code**

`ANTHROPIC_DEFAULT_SONNET_MODEL` and `ANTHROPIC_DEFAULT_OPUS_MODEL` were introduced in Claude Code 1.0.88 on August 22, 2025. They controlled three model aliases, the short names that stand in for models: `opusplan`, `opus` and `sonnet`. The same release also changed a default for Bedrock users, updating the default Sonnet model on Bedrock to Sonnet 4.